A team using Asana that wants to hand its busy work to AI agents can build workflows for that purpose through Smart workflows built with AI Studio. An organization that wants more effective goals, written to a common standard across the whole company, can turn to Smart goals. Anthropic's customer story lists each of these as a Claude-powered feature of Asana AI.